**Q: Is there a back-of-envelope formula for how long a Claude API task takes?**

Yes. A task's wall-clock time breaks down approximately like this:

```
task time = calls × time to first token + output tokens ÷ output speed + everything else
```

The first term charges you the startup wait once per call: time to first token is how long after sending a request the response starts. The second term is generation time, the number of output tokens (thinking included) divided by output speed in tokens per second. The last term covers what happens outside the model, such as tool execution and the network.

Fill in the terms from your own logs to see which one dominates. The formula is an approximation, so confirm any change by measuring it.